**Choosing a plugin version is a one-way step**

Once someone picks which version of an organization-owned Claude Enterprise plugin members are served, the plugin permanently leaves its default mode of following the newest version. The pick can come from a `POST /v1/organizations/plugins/{plugin_id}` request to the Plugins API, from an administrator's choice in claude.ai, or from a successful publish into the plugin by a member or administrator. Repeating any of these can move the selection to another version or confirm the current one, but nothing removes it. This state is called a pin, and the plugin shows it as `served_version_pinned: true`.